**Putting merged search results in relevance order**

A retrieval pipeline that queries both a vector index and a BM25 index ends up with a merged list of candidates, and that list is not always sorted with the best match on top. One fix is to hand the merged list to Claude together with the user's question and ask for a new ordering by relevance. The Claude Academy course "Claude with Amazon Bedrock" calls this added post-processing stage LLM-based re-ranking.